**If average quality matches the baseline and cost is down, what else could a final check on a Claude migration possibly fail on?**

Stability. A pre-registered confirm is a set of fresh runs of the cost search's winner, judged by criteria fixed in advance, and those criteria can include a stability clause. In a measured migration on a frontier-hard eval, the winner failed that clause: after drawing 11 of 20 on the selection pass, the identical configuration drew 11, 6 and 11 across three fresh confirm runs. The honest verdict was "cost cut firm, mean quality comparable within noise, noisier than baseline". If your cheaper Claude API configuration behaves this way, report the added noise alongside the saving instead of claiming plain parity.